A communications lead, Owen, has three recurring chores. He marks up the same tone problems in every draft he receives, he rewrites each update for several channels, and he struggles to compare vendor proposals scattered across files.

Each chore matches an example use of a custom Claude artifact, an interactive page Claude builds for a request. For reviewing, he can build a submission portal where Claude checks each draft against his voice and writing standards. For content, he can build a page where Claude transforms an update for different channels. For decisions, he can give Claude his context, such as the proposal files, and see his options laid out side by side.

Owen starts with the portal. He describes the problem in a conversation, says "Build this as an artifact," and asks to add Claude to it. Each person's use counts toward their own plan.